Filling in the form at https://claude.com/form/mcp-tunnels is how a developer asks to try tunneled connections from Anthropic to an MCP server that sits behind the developer's own proxy. The step exists because the capability, called MCP tunnels, is in research preview on Claude Platform and is opened by request. Claude Enterprise users should look to the separate guidance on MCP tunnels in Claude Enterprise.